**Q: I'm new to protocol writing and using the FDA clinical protocol template from the clinical-trial-protocol skill in anthropics/healthcare. Before I even get to the stats model, what do I have to say about each secondary endpoint?**

A: Section 9.4.3, Analysis of the Secondary Endpoint(s), starts by asking you to note whether the endpoint's analysis depends on the findings of the primary endpoint. Next, define the measurement or observation and describe how it is calculated, if that is not readily apparent. Then give its scale: nominal/binary/categorical, ordinal or interval. Finally, state whether it is measured as a single endpoint/summary measure or as a repeated measure. These items are requested for each secondary endpoint.